# Comparing the Five Example Philosophies in the algorithmic-art Skill

Anthropic's algorithmic-art skill, in the anthropics/skills repository, illustrates what it calls an algorithmic philosophy (a computational aesthetic movement later expressed in p5.js code) with five examples. The skill calls them condensed and says that a real philosophy should run to 4-6 substantial paragraphs.

| Example | Idea | Main technique | Visual rule |
|---|---|---|---|
| "Organic Turbulence" | Chaos constrained by natural law | Flow fields driven by layered Perlin noise | Color emerges from velocity and density |
| "Quantum Harmonics" | Discrete entities with wave-like interference patterns | Particles on a grid, each with a phase value evolving through sine waves | Constructive interference makes bright nodes, destructive interference makes voids |
| "Recursive Whispers" | Self-similarity across scales | L-systems or recursive subdivision | Line weights diminish with each recursion level |
| "Field Dynamics" | Invisible forces made visible | Vector fields built from mathematical functions or noise | Only the traces are shown |
| "Stochastic Crystallization" | Random processes crystallizing into ordered structures | Randomized circle packing or Voronoi tessellation | Color follows cell size, neighbor count or distance from center |

Three of the five use particles, each in a different way. In "Organic Turbulence", thousands of particles leave trails that accumulate into density maps, and multiple noise octaves produce turbulent regions and calm zones. In "Field Dynamics", particles are born at edges, flow along field lines, and die on reaching equilibrium or boundaries. In "Quantum Harmonics", they start on a grid and their phases interfere when they are near one another.

The other two build structures. "Recursive Whispers" grows branching, tree-like forms whose branches are slightly randomized but constrained by golden ratios. "Stochastic Crystallization" begins with random points and evolves them through relaxation algorithms, with cells pushing apart until equilibrium.